**Where does a federation rule's `issuer_id` come from?**

A workload identity federation (WIF) rule in an Anthropic organization refers to a token issuer by ID, so the issuer has to be registered first. For GitHub Actions workflows, registration means giving the Claude Admin API GitHub's token URL and a `jwks` setting of type `discovery`, under an `org:admin` OAuth token because API keys are rejected. The returned object's `id` is the value rules use. The Python SDK method (August 26, 2026 releases onward) is `federation.issuers.create()`:

```python
issuer = client.beta.organization.federation.issuers.create(
    name="github-actions",
    issuer_url="https://token.actions.githubusercontent.com",
    jwks={"type": "discovery"},
)
print(issuer.id)
```